**`meetingWithOptionalRecording` example chain**

`meetingWithOptionalRecording` is a two-step example in the Zoom plugin's authorization-patterns reference. Its first step, `getMeeting`, is required and needs `meeting:read`. Its second, `getRecordings`, is optional and needs `recording:read`; it looks up the `getMeeting` result and passes the meeting's `uuid` to `getRecordings`. A token without `recording:read` only skips that second step.

```javascript
const meetingWithOptionalRecording = [
  {
    name: 'getMeeting',
    required: true,
    requiredScopes: ['meeting:read'],
    execute: async (token) => getMeetingDetails(meetingId, token)
  },
  {
    name: 'getRecordings',
    required: false, // Optional - won't fail chain
    requiredScopes: ['recording:read'],
    execute: async (token, prev) => {
      const meeting = prev.find(r => r.name === 'getMeeting').data;
      return getRecordings(meeting.uuid, token);
    }
  }
];
```